**A 400 error after changing instructions mid-conversation**

A 400 error that appears after a developer rewrites the system prompt of an ongoing Claude Opus 5.6 conversation can come from the prefix check, which such an edit may fail. Two approaches avoid the problem. Roll out the revised system prompt only to conversations that have not yet begun, and deliver instructions to conversations in progress by adding them in a new message.